A legal operations specialist at a retailer is pulling files together before the team's first session with a new contracts tool and wants to know what to gather and how much. The commercial-legal plugin in Anthropic's claude-for-legal GitHub repository spells this out in Part 4 of its cold-start-interview skill, where Claude asks for two things in order. First come the standard templates, the company's own paper for the agreement types it uses most, because templates show the starting position before negotiation. Second come 5-10 recent signed agreements. More is better, and 20 gives a clearer pattern of where positions actually land. A team with fewer than five is asked to share what it can. She should therefore collect the templates first and then as many recent signed deals as she can, aiming for at least five.